**MCP (Model Context Protocol)**

MCP, short for Model Context Protocol, is an open-source standard for integrations between AI and tools. It gives an agent an easy connection to external systems, including databases, APIs, file systems and other specialized services. In the Claude Agent SDK for Python, an agent gains these connections when MCP servers are added to it. The Git MCP server, for example, lets an agent work with a repository's history and branches, and the official GitHub MCP server lets it work with issues, pull requests and CI/CD workflows.